**Settings tuned for Claude Fable 5 need a second pass**

System prompts, skills and similar instructions written with an earlier model in mind should be reviewed once they run on Claude Fable 5.2. The same goes for numbers: cost and latency recorded on Claude Fable 5 are measured again to form new baselines. Finally, the chosen thinking depth gets retested on the team's own evals across effort levels, the exercise called an effort sweep.